**Which beta flag does compaction with kept recent turns need, and is it passed identically everywhere?**

The required beta is `compact-2026-09-04`. Keep-tail compaction (summarizing older turns while resending the recent ones verbatim) needs it on the Messages API, on both the compaction request and the request that continues after the block. With the Python SDK on the Claude API, where `older` holds the messages to summarize:

```python
summary = client.beta.messages.create(
    model="claude-opus-5-6",
    max_tokens=16000,
    betas=["compact-2026-09-04"],
    messages=older,
    compaction={"type": "summarize"},
)
```

One platform has its own instruction. On Amazon Bedrock (bedrock-runtime), the feature is available through the InvokeModel API, and there you send the beta in the request body.